**What a program design toolkit prompt for Claude contains**

A prompt for a program design toolkit, the Excel planning workbook that Claude builds, works well in two parts. It first describes the program: target population, annual participant count, program structure and target outcomes. It then lists the components wanted:

- program description with mission and goals
- logic model (inputs → activities → outputs → outcomes)
- SWOT analysis with recommendations
- evaluation framework with indicators and data collection methods
- resource planning (staffing, budget)
- executive dashboard